Claude Academy is organized around the problems learners need to solve with AI, at work and in life, instead of simply showing how to use Anthropic's products and features. This follows Anthropic's principle that AI education should increase human agency. The materials also encourage learners to keep practicing the skills that matter to them in order to prevent skill atrophy. Its collection of legal use cases, for example, teaches how to use Claude while offering a chance to reflect on which tasks should stay with the learner.